**I need to change one field on an organization webhook endpoint in the Claude beta API. I assume I have to resend the whole configuration or the other fields get wiped?**

You don't. The update changes only the fields you send, so a request containing one field leaves the rest as they were. Updates use `POST` on the endpoint's own path, which also serves `GET` for retrieval and `DELETE` for removal. Creating and listing happen on the collection path:

```
POST   /v1/organizations/webhooks                        (create)
GET    /v1/organizations/webhooks                        (list)
GET    /v1/organizations/webhooks/{webhook_endpoint_id}  (retrieve)
POST   /v1/organizations/webhooks/{webhook_endpoint_id}  (update)
DELETE /v1/organizations/webhooks/{webhook_endpoint_id}  (delete)
```